**Q: I want to see people joining and leaving our Claude organization. I skipped the role-update event since I don't care about role changes. Was that a mistake?**

Yes, include it. Despite its name, `claude_user_role_updated` in the Compliance API activity feed covers more than a switch from one role to another. It is recorded when a user's role within the organization is changed, and also when the user is added to or removed from the organization. Filter for it with the `activity_types[]` query parameter:

```
GET /v1/compliance/activities?activity_types[]=claude_user_role_updated
```

The results mix role changes with additions and removals. A page can hold fewer than `limit` activities while `has_more` is `true`, so keep paging until `has_more` is `false`.